**Sending chart data from an MCP server to Claude Code**

Charts became available in more Claude Code environments on January 5, 2027: version 2.1.359 added them in WSL terminals, and in both the terminal and VS Code for Bedrock and Vertex AI. Authors of MCP (Model Context Protocol) servers got a related addition. A server that wanted Claude to chart some data, while keeping that data out of the tool's output, could attach it to a text block under `_meta["anthropic/chart"]`.